**There's a string like `req_018EeWyXxfu5pfWkrYcMdjWG` in my proxy logs for Claude API traffic. What is it, and is it worth keeping?**

That's a request ID, and it's worth keeping. Every Claude API response includes a `request-id` header with a unique value in that form. When the response is an error, the same identifier also appears in the body, in the `request_id` field, so you can take it from either place. Its practical use is support: when you contact Anthropic about a specific request, including this ID helps get the issue resolved quickly.